**Q: Checking something about Stripe: if a customer opens a dispute, business-pulse calls it out by name instead of burying it in a total. Correct?**

Correct. When Stripe is connected, the business-pulse skill in Anthropic's Small Business plugin reads disputes through a Stripe API read, and any dispute opened in the reporting window goes on the pulse's watch list, named.

Stripe supplies two other metrics for the Revenue & Sales section. Revenue is taken from paid invoices in the window, fetched with `list_invoices`. Failed payments come from an API read of charges/payment intents, and any failed charge over 200 in the business's currency is flagged. The dispute rule has no such amount attached: it says "any dispute opened in window".